**How to delete a project document from the command line**

These steps use curl and the Delete project document endpoint of the Claude API's Compliance API. The endpoint hard-deletes the document permanently, so confirm the target before running the command.

1. Store your compliance API key in an environment variable named `ANTHROPIC_COMPLIANCE_API_KEY`.

2. Put the document's tagged ID in `DOCUMENT_ID`. This string becomes the `document_id` path parameter and has a form like `claude_proj_doc_abc123`.

```bash
export DOCUMENT_ID=claude_proj_doc_abc123
```

3. Send the request:

```bash
curl https://api.anthropic.com/v1/compliance/apps/projects/documents/$DOCUMENT_ID \
    -X DELETE \
    -H 'anthropic-version: 2026-10-21' \
    -H "Authorization: Bearer $ANTHROPIC_COMPLIANCE_API_KEY"
```

Each line of that command has a job. The URL ends in the document ID, `-X DELETE` sets the HTTP method, the first `-H` sets `anthropic-version` to `2026-10-21`, and the second `-H` authenticates the call by passing the compliance API key as a bearer token in the `Authorization` header. The double quotes on the last line matter, since they let the shell expand the variable; single quotes would send the variable's name as literal text.

4. Read the response. A 200 status comes with a JSON object of three fields named `id`, `claude_project_document_id` and `type`. The deleted document's ID is in `claude_project_document_id`. The `id` field repeats the same value and is deprecated, so scripts should not depend on it.